Shift summaries at a bottling plant come from a Claude-based tool that follows a packaged reporting procedure. The right procedure runs every time, yet supervisors keep finding misaligned tables and an empty downtime column.

The procedure is an Agent Skill, a directory with a `SKILL.md` file of instructions, and these symptoms fall under output quality. That evaluation dimension asks whether the Skill produces correct, useful results, and generated reports with formatting errors or missing data fail it. When output quality stays consistently low, there are two responses: rewrite the instructions, or add validation steps. The plant's developer could spell out the table layout more precisely and add a step that confirms every column is filled before the summary is returned. The revised Skill must pass its full evaluation suite before being promoted.